Medicaid claims raise two points in the fraud-detection skill of anthropics/healthcare. State plan amendments, fee schedules and other state-specific coverage policy arrive as a feed from each customer; the skill does not ingest them from anything public. Separately, no column on a claim decides whether the NCCI detectors D1, D2 and D11 use the Medicaid MUE/PTP tables. That routing is done by the `lob` argument.